**Where the Claude Tag model list comes from**

Claude Tag is Claude working inside Slack, and every reply it posts comes from one Claude model. Model choice is part of Claude Tag on Team and Enterprise plans. Individual plans (Free, Pro, Max, or Ultra) and third-party deployments don't have it.

Two parties shape the set of models a member can pick from. Anthropic manages the list of models on offer. The organization's settings then narrow that list, and what remains is the set its members can use in Slack. The options include Opus and Sonnet models, drawn from whatever the organization allows.

In channels, the organization's list is the one that counts. A member's own Claude account may have its own model access, but a channel applies the organization's list regardless of that access. Two people posting in the same channel therefore work from the same allowed set, even if their accounts differ in which models they can reach.

Members don't have to cross-check what Slack shows them against the organization's policy, because the filtering has already happened. Model lists appear in two places:

- The model selector for one-to-one direct messages, found on the Claude app's **Home** tab when model selection is enabled for the organization.
- The models Claude offers when a member wants to switch a conversation to a different model.

Both lists contain only models from the organization's allowed set. The direct message selector also shows each model family as an option such as **Opus (latest)**, ahead of the specific versions, and that option starts each new direct message conversation on the newest model of the family.